**Sizing storage for a session archive. How large can tool-call data get in a Compliance API transcript?**

By default, the Compliance API (Claude Enterprise only) truncates each tool input to 10,000 bytes. For tool results the same 10,000-byte default applies to each text entry, so the limit is counted per entry. On request, you can get up to about 1 MiB instead. These numbers are identical for local sessions (on users' machines) and remote sessions (in the cloud).

OpenTelemetry logging for Cowork and Claude Code carries less detail. Tool inputs arrive as truncated summaries, and tool results as metadata such as size and success. Claude Code does offer an optional setting to capture result content, and that setting is size-capped.